**Which model answered, and at what token count, in a Claude Code mod**

For every model request, the Claude API reports four counts that a Claude Code mod can read: `input_tokens`, `output_tokens`, `cache_read_input_tokens` for tokens read from the prompt cache, and `cache_creation_input_tokens` for tokens written to it. Alongside them is `model`, naming the model that answered. All five sit in `result.usage`, on the finished result that `yield* next(e)` produces in a JavaScript `turn.step` hook.

```javascript
on('turn.step', async function* ($, e, next) {
  const result = yield* next(e)
  if (result.usage) $.ui.log('in ' + result.usage.input_tokens + ', out ' + result.usage.output_tokens)
  return result
})
```